**Three route groups for a user management API**

Registering, logging in, logging out, refreshing a token, and requesting or completing a password reset belong under `/api/auth`. Getting, updating or deleting a profile and changing a password belong under `/api/users`. Listing users, getting one, updating a status and deleting a user are admin-only operations under `/api/admin/users`. Each route is given to Claude Code as a method, a path and a purpose, as in `POST /api/auth/login - User login`. This endpoint list comes from the well-structured REST API prompt example in Anthropic's guide "Scaling agentic coding across your organization".